**The shortcut that doesn't lock anything**

Short on admin rights for a pilot group of Windows PCs, help-desk technician Carlos found a registry key he could write to without an elevation prompt. He put the team's Claude Code restrictions there and reported the machines as locked down.

The key he used is one of Claude Code's managed settings sources:

```
HKCU\SOFTWARE\Policies\ClaudeCode
```

It is the Windows user registry, available on Windows only, and it has the lowest priority of the four sources. Because it is writable without elevation, the developers can change it just as Carlos did. It should be treated as a convenience default rather than an enforcement channel.

For policy that resists tampering, Carlos should ask an administrator to deploy it to `HKLM\SOFTWARE\Policies\ClaudeCode`, which requires admin privileges to write and works with any API provider.